**Sorting incoming NDAs by how much review they need**

An in-house legal team that receives non-disclosure agreements (NDAs) needs to know quickly which can go for signature and which need a lawyer's attention. Anthropic's Legal Productivity Plugin, found in the GitHub repository anthropics/knowledge-work-plugins, sorts them into three colors: an NDA with significant issues is RED and requires full counsel review, one with particular issues for counsel to look at is YELLOW, and one fit for standard approval is GREEN and is routed for signature. The user pastes or uploads the agreement, and the rapid screen against standard criteria is run with this command:

```
/triage-nda
```